**Accepted by the API, but possibly misread**

A late result, meaning an async tool result for an earlier call, can pass the Claude Messages API's checks and still be misread. Sent along with a paused response, it might be taken by Claude for text in another tool's output, after which Claude might tell the user and wait. To avoid this, return the response with no `user` message following it, and save the late result until a response arrives that isn't paused. This handling applies to a response with an unfinished server tool or MCP connector call and `stop_reason` `pause_turn`.